**The `description` string of `get_quote`**

`description` is the plain-language field of a Claude tool definition, placed between `name` and `input_schema`. In Anthropic's customer support agent guide, the one written for the `get_quote` tool has two sentences. The first says what the tool does, namely calculating an insurance quote from user input. The second says what comes back, a premium expressed per month.

```python
"name": "get_quote",
"description": "Calculate the insurance quote based on user input. Returned value is per month premium.",
```